**Choosing examples for a Claude prompt: failure cases and relevance**

Examples in a Claude prompt, meaning sample inputs paired with ideal outputs, should be selected by two best practices. Include examples that address your most common failure cases, and keep every example relevant to your specific task. In a prompt that classifies tweets as "Positive" or "Negative", a sarcastic tweet labeled "Negative" meets both tests if sarcasm is where results most often go wrong.